**What Step 4 of the clinical-trial-protocol skill leaves on disk**

The clinical-trial-protocol skill, part of the healthcare plugin in Anthropic's GitHub repository anthropics/healthcare, drafts clinical trial protocols in stages and saves its progress as files in a `waypoints/` folder. Its fourth stage is the subskill called Clinical Protocol Operations and Statistics.

Step 4 deliberately covers a limited part of the protocol. By writing only Sections 8-11, it keeps its output within token limits. It also cannot run unattended, because the sample size calculation is interactive and needs input from the user.

Two new files come out of the step. The text of Sections 8-11 goes into `waypoints/04_protocol_operations.md`, and the results of the sample size calculation go into `waypoints/02_sample_size_calculation.json`.

Two existing files are updated as well. In `waypoints/02_protocol_metadata.json`, step 4 is marked complete and a `waypoint_files` entry is added. For `waypoints/intervention_metadata.json`, Claude is told to add the string "04-protocol-operations" to the `completed_steps` array and to set `protocol_status` to "sections_complete".

That status value describes sections, and it does not mean that a single assembled document exists. According to the subskill's closing notes, Step 4 generates the final sections but leaves them "not yet concatenated". The material is still spread across `waypoints/02_protocol_foundation.md` from Step 2, `waypoints/03_protocol_intervention.md` from Step 3, and the new operations file. The user has to continue to Step 5, which creates the final concatenated protocol as `waypoints/protocol_complete.md`.